**A colleague said permission policies went GA for some Claude models and the header is optional now. Can I remove it?**

Keep it. Permission policies in Claude Managed Agents, which control which agent, MCP and custom tool calls can run, are in beta on every model. No model has them outside the beta, and the required beta header is:

```
managed-agents-2026-04-01
```

Perhaps the confusion comes from the fact that permission policies are always on in the Managed Agents API. "Always on" means there's nothing extra to activate for policies once you're using Managed Agents. It doesn't change the beta status or remove the header requirement.